Nine sample requests are all that a developer uses to test a Claude-powered moving-quote assistant, and the score jumps whenever the piano question goes differently. A coworker suggests loading all 600 requests from last season.

Neither size suits a first eval, meaning a set of inputs plus a way to run the app on them and grade the outputs. The Claude API skill's build-eval workflow (`/claude-api build-eval`) recommends between fifteen and a hundred inputs. Under fifteen, a single flaky case swings the score. Well past a hundred, the company's owner will not really review every case, which defeats the sign-off on the inputs.

The developer starts with about fifty and can grow the set later. One caveat applies: if repeated rounds of tuning against the score are planned, the size must also be checked against the improvement that the team hopes to detect.